**Is that really a $50,000 daily limit?**

*I saw this in a sample row from List Effective Spend Limits and nearly fell over. Also, why are the numbers quoted?*

```json
{
  "amount": "50000",
  "currency": "USD",
  "period": "daily",
  "period_to_date_spend": "12050.5"
}
```

It is $500 per day. The beta Claude API endpoint `GET /v1/organizations/spend_limits/effective` (Claude Enterprise organizations only) sends money values as JSON strings in the minor unit of `currency`, which for USD is cents. The `amount` is an integer string, while `period_to_date_spend` may carry fractional minor units up to three decimal places, because metered usage is not rounded to whole cents. So `"12050.5"` is 12,050.5 cents. Be aware that `period_to_date_spend` reads `"0"` when the spend reading is temporarily unavailable.